Podcast show notes are the whole output of one solo developer's Claude API project, and his evaluation so far is modest: each note is scored for accuracy, once, under two prompts. He has no repeated runs, data splits or confidence intervals, and he is about to fill his report data with placeholder zeros.

Placeholders are unnecessary in the hillclimb eval report. Its data file, `state.json` (schema v2), treats every field as optional unless it is marked required, and the renderer that builds `report.html` shows what is present and hides what is absent. A file with just `metrics`, `variants` and `examples` renders fine.

The same format grows with the project. Once he adds reps, splits, judge explanations, attachments and CIs, a maximal `state.json` renders all of those as well.